To speed up large uploads, Viktor adds a layer to his gateway that encodes outgoing request bodies and labels them with a header. Calls to Claude that worked before now return HTTP 400.

The header is `Content-Encoding`, and the Claude API's Messages API (`POST /v1/messages`) distinguishes two failures in `error.details.error_code`:

- `request_body_encoding_invalid` means the request body is not valid for its `Content-Encoding`.
- `request_body_encoding_unsupported` means the request's `Content-Encoding` is not supported.

The two codes send Viktor to different places. With the first, the bytes do not fit the declared encoding, so he checks whether the gateway actually encodes the body as the header claims. With the second, the declared encoding itself is the problem, however correctly the body was produced.